**How do I strip every MCP server from a Claude Managed Agents agent? And is dropping just one of them a different operation?**

Both go through an agent update. The array fields `tools`, `mcp_servers`, and `skills` never merge: the array you send fully replaces the stored one. To remove everything, pass an empty array or `null` (`None` in Python):

```python
client.beta.agents.update(
    agent.id,
    version=agent.version,
    mcp_servers=[],
)
```

To drop a single server, send the complete list of the servers you want to keep, minus that one. Leaving `mcp_servers` out of the request changes nothing, because omitted fields are preserved. Claude Managed Agents is in beta.